Only one message carries the prompt caching marker when the Claude Cookbook's session memory compaction recipe (January 2026) prepares a conversation for the Claude API: the final user message, in line with the standard API call pattern. All messages, marked or not, become a content list with a `{"type": "text", "text": text}` block. With `last_user_idx` holding the position of that final user message, the key lines are shown below. The Python helper that does this is `add_cache_control(messages)`.

```python
content_block: TextBlockParam = {"type": "text", "text": text}
if i == last_user_idx:
    content_block["cache_control"] = {"type": "ephemeral"}
```